Three questions keep an aquarium supplier's on-call engineer refreshing a status page: did someone ship a new version of the reorder agent, is the nightly job still switched on, and did last night's run finish? A loop that asks the API every minute is the current answer.

Webhooks for Claude Managed Agents, which notify an application when something happens, were extended on June 30, 2026 to cover all three questions. The release added these groups of events:

- Agent events, for cases such as a newly published agent version.
- Deployment events, for cases such as a paused deployment.
- Deployment run events, for cases such as a failed scheduled run.

An application could react to each of these without polling. The engineer routes the three groups to the team's alert channel and retires the minute-by-minute loop.